The Claude API's text editor tool (`str_replace_based_edit_tool`) is better served by requests that say which file to examine and what is wrong with it. "There's a syntax error in my primes.py file that prevents it from running. Can you fix it?" supplies both. "Can you fix my code?" is vague and less helpful. Clear context helps Claude identify the right files and make appropriate changes.